**An action was blocked but is missing from Recently blocked**

In Claude Code auto mode, an action can be stopped without appearing on the **Recently blocked** tab of `/permissions`. This happens when the classifier model that reviews actions never delivers a usable decision. Its request may have been refused by a safety check that operates separately from auto mode, or its reply may have been impossible to parse. Claude Code then blocks the action and leaves it off the tab. This is the case of having no verdict from the classifier.